Your team may attach a standard cleanup rule to every new Amazon S3 bucket. Leave it off a bucket that you build yourself for Enterprise Frontier Safeguards (beta) customer-owned storage, which holds a workspace's Sealed Safety Data in your own cloud account. Any additional rule that expires objects causes a failure of **Test setup**, the Claude Console's check of your setup, and so does the absence of a required rule. The bucket should carry exactly the lifecycle rules in the CloudFormation template from the **Connect storage** dialog, with nothing added.